Three events reshape what a live-auction assistant on Claude Sonnet 5.6 may do. The sale moves from preview to bidding, a video feed comes online, and a closed lot must no longer accept bids. Today the developer restarts the chat each time.

These match the typical reasons for mid-conversation tool changes, a Claude API beta: a mode switch, a resource that has become available, and a capability the application wants to revoke. The application appends a `system` message holding `tool_addition` or `tool_removal` blocks, and the cached prompt prefix survives. In Python:

```python
{"role": "system", "content": [
    {"type": "tool_removal", "tool": {"type": "tool_reference", "name": "place_bid"}},
]}
```

A removal sits immediately before an assistant message or last in `messages`. A tool added by reference must already be in `tools[]`, with `"defer_loading": True` if it starts hidden. Send `inline-tools-2026-09-15` or `mid-conversation-tool-changes-2026-07-01`; Claude Sonnet 5 is unsupported.